**Q: I've run utilization review teams for years. What has to be verified before the decision stage of Anthropic's Prior Authorization Review skill counts as finished?**

Subskill 2 (Decision & Notification) of that skill, in the anthropics/healthcare GitHub repository, has a seven-item quality checklist to clear before it completes:

- The final decision is determined.
- An authorization number is generated, if the request was approved.
- Denial reasons are documented, if it was denied.
- Documentation requests are specific, if it was pended, meaning left pending with a request for more documentation.
- The provider letter is generated.
- The decision file is created.
- All files are written successfully.

Three items are conditional on the outcome, so only one of them applies to a given request. The other four apply to every decision.